**`deployments.create()` in Claude Managed Agents**

`deployments.create()` creates a deployment, the mechanism for running a Claude Managed Agent on a schedule. The call takes a `schedule` and `initial_events`. Every time the deployment fires, it creates a session, which is one run of the agent, autonomously. Because of that, the per-session kickoff with `user.define_outcome` or `user.message` is skipped entirely for scheduled jobs.